"Sync from GitLab" creates an organization plugin marketplace from a GitLab project on Claude's Team and Enterprise plans (beta). Open Organization settings > Plugins & skills, go to the "Marketplaces" tab, click "Add," and choose it. Enter the project's HTTPS URL in GitLab repository URL, for example `https://gitlab.example.com/platform/claude-plugins`; projects in nested subgroups are fine. Leave Sync automatically on if pushes should trigger syncs, pick the Default access for the plugins, and click "Create." Claude reads the default branch and validates the marketplace file first, then names the marketplace after the project path.